**No default fields on Google Drive comments**

Reading comments on a Google Drive file requires stating which fields to return, because comment endpoints in the Drive API v3 have no default. Every such request needs an explicit `fields=` param. For a listing, the value must reach into comment subfields, for example `comments(id,content,author,resolved,replies)`. Paging uses `pageSize` and `pageToken`, and `includeDeleted` and `startModifiedTime` are accepted too. The google-drive-api skill in Anthropic's claude-tag-plugins gives the listing endpoint as `GET /files/{fileId}/comments`.